21 CFR 312.32(c)(2) sets the sponsor's deadline for unexpected fatal or life-threatening suspected adverse reactions. The FDA clinical protocol template in Anthropic's clinical-trial-protocol skill quotes it: "the sponsor must also notify FDA of any unexpected fatal or life-threatening suspected adverse reaction as soon as possible but in no case later than 7 calendar days after the sponsor's initial receipt of the information."